# How to change the GitHub repositories of a Claude Tag Bundle

A Bundle in the beta Claude Tag API can give Claude write access or read-only access to GitHub repositories, kept as two lists. Both operations on them share one path.

```
GET  /v1/organizations/claude_tag/bundles/{bundle_id}/repositories
POST /v1/organizations/claude_tag/bundles/{bundle_id}/repositories
```

1. **Read the current lists.** Get Bundle Repositories reports each repository under its current name. The answer leaves out access to a personal account's repositories and any access that Claude's GitHub App cannot use now.
2. **Choose which lists to send.** Update Bundle Repositories replaces a list that it receives. Omit a list to keep it, and send null or an empty list to clear it.
3. **Send both lists for a move.** Shifting a repository from read-only to write access, or back, requires the two lists in the request.
4. **Check new entries.** Any entry that the list does not hold yet must be available to the organization.
5. **Take care with `owner/*`.** Access that the read did not show normally survives an update untouched. The single exception arises when `owner/*` is added: that removes access to a repository that Claude's GitHub App no longer reaches in that GitHub organization.

Two general rules also apply, and they hold equally for Update Bundle and Update Bundle Plugins. When two updates are sent, the later one wins. Certain Bundles are managed in claude.ai, and an attempt to update one of them is answered with 400.